**Discovery call script: qualifying an account for Linked billing**

Account managers can use these prompts when a prospect asks to pay for Claude usage themselves instead of through our invoice.

*Open with the offer.* "We support Linked billing, which is part of Claude Platform OAuth. The Claude usage you generate inside our product would be paid by your own Claude organization. It is a beta feature, so it can change, and it might not be suitable for production use."

*Ask how they pay.* "Does your Claude organization pay Anthropic directly?" A yes is required. Of the three things Linked billing depends on, this is the one the customer brings. The other two are ours: the OAuth app that registers our product with Anthropic, and an identity provider that issues tokens to our back end.

*Ask who can approve.* "Who holds the Admin or Billing role in that organization?" Write down a name. A person without one of those roles cannot approve our app, however senior they are.

*If they ask whether they must create something.* They do not register the app. An Admin of our own Claude organization created it in the Claude Console, and their part is to approve it.

*If they ask how often approval comes up.* "Once. Approving creates a connection between your organization and our app. After our back end completes the code exchange that follows your approval, Anthropic can bill your organization for the requests we make for you."

*If they ask about leaving.* "The connection lasts until one of us ends it, and either side can."